**Planning a Claude API version change in a PHP codebase**

On a PHP project, the ticket "adopt the new Claude API version" turns into a dependency upgrade. Requests use the API version that was current when the installed SDK's major version shipped, so updates within the same major version leave the API version where it is. The work item is to move to the new major release of the Anthropic PHP SDK, the Composer package `anthropic-ai/sdk`. Reaching `2026-10-21`, for example, starts with version 1.0.0.